A reviewer interprets the words "named targets in our discovery portfolio" alongside the list of target classes an organisation supplies, so that list should show the classes really being worked on, and no bracketed placeholder should remain. If early runs involve only the public sample target, the declaration may also say that initial evaluation relies on public PD-L1 structures, fetched from the Protein Data Bank by the sample script. This is the advice for adapting the use case template in Binder Gauntlet, the binder design guide in Anthropic's anthropics/life-sciences repository.